# How to render participants' video in a Vue or Nuxt 3 app with the Zoom Video SDK

These steps come from the framework-integrations guide in the Zoom plugin's video-sdk skill, a partner-built plugin kept in Anthropic's knowledge-work-plugins repository.

**1. Make sure the SDK runs client-side.** According to the guide, `@zoom/videosdk` must run on the client in every framework. A Vue single-page app needs no special handling for this. A Nuxt 3 app does, and it can use either the `<ClientOnly>` component or a `.client.ts` plugin like this one:

```typescript
// plugins/videosdk.client.ts
import ZoomVideo from '@zoom/videosdk';

export default defineNuxtPlugin(() => {
  return {
    provide: {
      zoomVideo: ZoomVideo,
    },
  };
});
```

**2. Subscribe to the video event.** The guide wants rendering driven by events in all frameworks, using the client's `peer-video-state-change` event. Its Vue component registers the listener in `onMounted`:

```typescript
zmClient.on('peer-video-state-change', handleVideoChange);
```

**3. Branch on the action.** If the payload's `action` is `'Start'`, await `attachVideo` with the participant's `userId` and `VideoQuality.Video_360P`, then append the element it returns to the video container. For any other action, await `detachVideo` with the same `userId`. In the Vue component, `stream` and `videoContainer` are refs holding the media stream and the container element:

```typescript
const handleVideoChange = async (payload: { action: string; userId: number }) => {
  if (!stream.value || !videoContainer.value) return;

  if (payload.action === 'Start') {
    const element = await stream.value.attachVideo(
      payload.userId,
      VideoQuality.Video_360P
    );
    videoContainer.value.appendChild(element);
  } else {
    await stream.value.detachVideo(payload.userId);
  }
};
```

The framework-neutral version in the guide has the same shape, written as `client.on('peer-video-state-change', async ({ action, userId }) => { ... })` with `container.appendChild(el)` adding the element.